A consulting firm's staff use Cowork with an O365 MCP connector. A developer building the firm's screening service traces one request, "Find my calendar for tomorrow", to learn which steps he will get to inspect.

With Inference hooks in a Claude Enterprise organization, the AI security server (the HTTPS service that returns allow or deny verdicts) is consulted at three points, and the flow waits for a verdict at each:

1. The prompt, going from Cowork to Claude.
2. The tool call, going from Claude to the connector. This step is hooked only with **Validate tool calls** on.
3. The tool result, the meetings returning from the connector to Claude.

The fourth step, Claude's final response back to the application, is not hooked today. His rules can act on the request, the calendar call and the returned meetings, but the finished schedule isn't sent for a verdict.